Every few weeks the members of a university investment club each bring a candidate stock to discuss. Kwame has been told to look at companies that sell software to businesses, and he has no names yet. He wants a starting list of strong candidates.

The Equity Research plugin in the Claude plugin marketplace addresses this under the heading Idea Generation. The listing offers an example prompt that happens to target Kwame's area:

```
Screen for high-conviction investment ideas in the enterprise software sector
```

This prompt suits someone who starts with a sector and no company. It asks for a screen, sets the bar at "high-conviction" ideas, and limits the search to the enterprise software sector. The plugin's Earnings Analysis and Initiating Coverage examples differ, since they begin from a named company, AAPL or Shopify. Kwame can add Equity Research to Claude and enter the prompt as written.